Testing Claude Models on Google Cloud (Anthropic managed) locally under your own Google account means that account must hold `roles/claude.user` on the project. With the gcloud CLI installed, see which project it's set to, then add the role:

```bash
gcloud config get-value project

gcloud projects add-iam-policy-binding my-project-id \
  --member="user:you@example.com" \
  --role="roles/claude.user"
```

Swap in your real project ID and email address. You can make this grant only if you're permitted to change the project's IAM policy, because `add-iam-policy-binding` modifies that policy.